**What do typical values look like for a key's ID, type and status when you fetch it from Anthropic's Admin API? I assumed the ID would be the `sk-ant-...` string.**

The ID in the example is a separate identifier that starts with `apikey_`. The Admin API's Retrieve API Key endpoint (`GET /v1/organizations/api_keys/{api_key_id}`, Admin API key required) returns an `APIKey` object, and its example response includes these values:

```json
{
  "id": "apikey_01BcDeFgHjKmNpQrStUvWxYz",
  "key_type": "user",
  "name": "Developer Key",
  "status": "active",
  "type": "api_key"
}
```

This excerpt leaves out the other fields. Note that `type` and `key_type` are distinct: `type` is `"api_key"` and `key_type` is `"user"`. The `sk-ant-` text appears only in shortened form, in `partial_key_hint`, because the secret value is never returned.